**`user.message` can change an `auto` verdict, within limits**

`user.message` is an event whose text the Claude Managed Agents server counts as the developer's intent when it evaluates tool calls under the `auto` policy. The description of a `user.define_outcome` event is treated the same way. Intent stated in either one can lead the server to allow a call that it would otherwise deny, and end-user text relayed there has that effect too. The limit is that some calls are evaluated as high-risk no matter what the text says.